**Default permission policy, toolset by toolset**

The default permission policy is the approval rule that Claude Managed Agents on Amazon Bedrock (beta) assigns to a toolset whose `default_config` sets no policy. There is no single default, because the value depends on the toolset:

| Toolset | Default |
| --- | --- |
| Memory toolset | `always_allow` |
| Agent toolset (built-in tools) and MCP toolsets | `auto` |
| Agent toolset and MCP toolsets where `auto` isn't available | `always_ask` |

The field is spelled `defaultConfig` in Java and PHP and `DefaultConfig` in C# and Go.